On a shared university cluster, a doctoral student named Mei sees Claude Code report that it could not refresh her login because `the disk that holds the Claude Code config directory (~/.claude by default), or your disk quota on it, is full`. The disk shows plenty of free space, so she suspects a mistake.

Claude Code produces this same message in two other cases: running out of disk quota and running out of inodes. Each file takes one inode, whatever its size.

Mei should delete her own files on that disk and try again. If the message returns, she should delete many small files rather than a few large ones, since each deleted file accounts for one inode regardless of how big it is. Signing in again won't help with this error.